The patent-mode guardrails of the `/claim-chart` skill in Anthropic's claude-for-legal repository include three rules on how rows are presented. "Claim construction candor" requires every construction-dependent row to state the construction assumed and the construction under which the mapping fails. "DOE candor" says that a doctrine-of-equivalents mapping is not equivalent to a literal one, and that prosecution history estoppel and dedication-to-the-public risks are flagged per element. "Indirect is separate" keeps induced and contributory infringement out of direct-infringement rows.